The rules-summary job at a board game database shows editors a countdown of how long they have left to download Claude's output. Its developer started that countdown at the moment the job finished, and one editor found the output unavailable while the timer still showed hours remaining.

The clock was anchored to the wrong event. The Message Batches API, which processes Messages requests asynchronously in bulk, stores request and response data for up to 29 days, and the period begins when the batch is created. The field to count from is `created_at`, not the processing `ended_at` time.

Processing can take up to 24 hours, so a slow batch may have used about a day of its 29 before any results are ready. After 29 days from creation, results can no longer be downloaded. Starting the countdown at `created_at` makes the display match that cutoff.